**Authenticating to manage service account members of a Claude API workspace**

Five beta Claude API endpoints list, create, get, update and delete service account workspace members, and none of them works with an Admin API key. A caller can obtain the right credential by running this command:

```
ant auth login --scope org:admin
```

The alternative is to get it from a workload identity federation rule. Either route supplies what the Service Account Workspace Member endpoints demand, an OAuth access token scoped to `org:admin`.